Required keys are the keys a verifier demands signatures from on a newly fetched checkpoint (the signed commitment) of the Access Transparency transparency log, a beta Compliance API feature. They are the keys that Anthropic's Published key fingerprints table shows as signing on the date of the fetch, regardless of what the served key set contains. Exclude any key whose algorithm you do not support, and before February 12, 2027, exclude the ML-DSA-65 key too. On the switch date of a planned rotation, require either the old ECDSA key or the new one, whichever the checkpoint names.